**Returning members to an earlier plugin build**

Suppose a release pipeline for a Claude Enterprise organization has served a plugin build and now needs to go back to a previous one. The Plugins API handles this with the same call that moves members forward. Put the earlier version's ID in the `served_version_id` field to roll back, or the new version's ID to promote, and send it to the plugin:

```
POST /v1/organizations/plugins/{plugin_id}

{"served_version_id": "<the version's ID>"}
```